**`OfSearchResult` in the Anthropic Go SDK**

`OfSearchResult` is a field of `anthropic.ContentBlockParamUnion`, the union type for a request content block in the Anthropic Go SDK. Setting it makes the value a Claude API `search_result` block, which passes developer-retrieved text to Claude for retrieval-augmented generation with citations. The field takes a pointer to `anthropic.SearchResultBlockParam`, so the struct literal is preceded by `&`:

```go
block := anthropic.ContentBlockParamUnion{OfSearchResult: &anthropic.SearchResultBlockParam{
    Source:    "https://docs.example.com/exports",
    Title:     "Exports",
    Content:   []anthropic.TextBlockParam{{Text: "Exports are generated as CSV files."}},
    Citations: anthropic.CitationsConfigParam{Enabled: anthropic.Bool(true)},
}}
```